A warehouse assistant assembles each Claude request on the fly. The instructions include the current shift's notes, and the tools that Claude may call come out in whatever order the Python code collects them. Its developer wants repeated requests to cost less.

Prompt caching in the Claude API reduces costs by caching large context, but it works as a prefix match, so one changed byte invalidates everything after it. Three design habits follow from that rule. The system prompt is frozen, with the same text on every call. The tools are listed in a deterministic order. Volatile content, such as the shift notes, is placed deliberately, after the stable material that should stay cached.

With the request arranged this way, the developer passes `cache_control={"type": "ephemeral"}` to `client.messages.create()` in the Python SDK and reads `response.usage.cache_read_input_tokens` to confirm that tokens come from the cache.